**Q: Can I paste `link_peaks_to_genes` from the scvi-tools skill into my notebook and run it as is?**

No, it is only a sketch. The function appears in the MultiVI reference of the scvi-tools skill, part of the bio-research plugin in anthropics/knowledge-work-plugins. It takes a trained MULTIVI model, a MuData object, and `distance_threshold`, the maximum peak-to-gene distance in base pairs, which defaults to 100,000. Without its docstring, the code is:

```python
def link_peaks_to_genes(model, mdata, distance_threshold=100000):
    # Get imputed values
    rna_imputed = model.get_normalized_expression()
    atac_imputed = model.get_accessibility_estimates()

    # Correlate peak accessibility with gene expression
    # for peaks near gene promoters
    # ... (requires genomic coordinates)

    return peak_gene_links
```

It is meant to return a DataFrame of peak-gene links, but the correlation step is left unimplemented and `peak_gene_links` is never defined. You have to supply genomic coordinates and write that step yourself.